**Why would Claude Code say it "stopped" an OAuth request while I was connecting an MCP server?**

An OAuth endpoint redirected the request, and Claude Code halted it. The message comes in two forms. One names where the request was redirected:

```text
Stopped an OAuth request, which can hold secrets: https://auth.example.com redirected it to https://other.example.com. Ask the owner of https://auth.example.com to remove that redirect.
```

The other reports more than 5 redirects:

```text
Stopped an OAuth request: https://auth.example.com redirected it more than 5 times. Ask the owner of https://auth.example.com to fix those redirects.
```

Either one means Claude Code stopped an OAuth request for the MCP server because of redirection.